**Q: I figured a new Claude Code scheduled task starts with no integrations until I opt in. Is that how it works?**

It's the opposite. When you create a Claude Code cloud scheduled task (formerly a routine, in research preview), all of your currently connected connectors are included by default. Connectors are the claude.ai integrations on your account, and a run can use them to read from and write to external services. Remove the ones the task doesn't need to limit which tools Claude can access during the run.

You can add connectors directly from the task's creation or edit dialog. Outside that dialog, manage or add them at claude.ai/customize/connectors, or run `/schedule update` in the CLI.